A volunteer engineer for an amateur soccer league is about to test the fixtures MCP gateway from the Docker host, and her first thought is to reuse the server's whole settings file. Its key path, `/run/cma-server/agent-identity/signing-key.pem`, is the server's, not the one on her machine.

In self-hosted Claude Managed Agents, `cma-server check-gateway`, the command that sends a gateway valid and invalid agent tokens, gets a separate settings file such as `check-gateway.yaml`. She builds it in two steps.

First, she copies only the `mcp` and `agent_identity` sections from the server's settings, adding `limits.mcp_call_timeout` if the server sets it. Second, she edits `key_file` in the copy to the key's path where the command runs, such as `./agent-identity/signing-key.pem`. Her key directory was moved into `compose`, so the line under `agent_identity` becomes:

```yaml
key_file: ./compose/agent-identity/signing-key.pem
```

She passes the file with `-config check-gateway.yaml`.